When a remote MCP server uses an authorization server, Claude has to identify itself to it in some way. While you add a custom connector, Claude picks a method, and that pick should stand unless the server's own documentation calls for another. The method is controlled by the **OAuth client** setting in the **Add custom connector** dialog. If you can't find it, check the sign-in choice, because selecting **No sign-in** or **API key** removes it from view.